"I can see the launch tracker, but all I can do is leave comments," a designer tells Amara, the product manager who built it with Claude. Amara had added him by email an hour earlier and has been typing in his updates for him ever since.

Nothing is broken. The tracker is a custom artifact, an interactive page Claude built for her request, and people added to a shared Claude artifact can comment at first. Adding and changing the shared entries takes a higher level of access.

Amara fixes it by opening Share on the artifact and giving the designer more access. This is how an owner lets teammates in the organization add and change shared entries alongside her. She repeats the step for each teammate who should update tasks and leaves the others able to comment.